**Q: User sends "cancel that" as a normal message. Call closed?**

Not by the message itself. In Claude Managed Agents sessions that use async tools (beta, header `managed-agents-2026-04-01`), a `user.message` event neither allows nor denies a tool call, so a call waiting for confirmation still needs a real allow or deny from your client. A message also doesn't close a call or end a script. The exception is after some kinds of stop, where a message can have that effect.

The agent can read "cancel that" and may choose to end a script, but it might not. For a guaranteed stop, send a `user.interrupt` event, which ends every open script of the threads that it reaches and closes their open calls.